Linking a claude.ai project into a Cowork project lets Cowork sessions draw on that project's knowledge. A Cowork project lives on your computer, while a claude.ai project lives in your Claude account, and a link doesn't change that. The two aren't merged: the claude.ai project stays where it is and remains a project of its own.